Retrieving a spreadsheet that was generated through the Claude API is a separate step from asking for it. In the October 14, 2025 Claude Cookbook tutorial on Skills (a beta feature that loads packaged instructions and code), `claude-sonnet-4-6` gets the request with the `xlsx` skill loaded and builds the file through code execution. What identifies the new file in the response is its `file_id`. The developer then performs the download, with the beta flag `files-api-2025-04-14` enabled, using the Files API.